Security posture requests in the Compliance API pass through two rate limits in sequence. First comes the shared limit of 600 requests per minute across all `/v1/compliance/*` endpoints. Any request it admits then counts against a lower limit that belongs to the Security posture endpoint alone. Both limits are keyed to the parent organization. Because of this order, a request that the endpoint's own limit refuses has already used one request of the shared limit.